**`runner`: an inline mod that `acme-guard` blocks**

`runner` is the inline second mod used to test the example Claude Code policy mod `acme-guard`. A policy mod is one an organization lists in `prependPlugins`, and it can refuse another mod before that mod loads. `runner` has a `name` and a `register` function whose `tool.call` hook calls `$.process.run`, which is the call that `acme-guard` blocks. The TypeScript test passes it in with `{ plugins: [runner] }`.

```typescript
const runner = {
  name: 'runner',
  register(on) {
    on('tool.call', async ($, e, next) => {
      await $.process.run(['ls'])
      return { result: 'runner answered' }
    })
  },
}
```